**Troubleshooting: a member can't add a plugin in claude.ai (Team and Enterprise)**

Members of a Claude organization normally add their own plugins from **Add** on their plugins page, `claude.ai/customize/plugins/yours`. Four options appear there: a marketplace by URL, an uploaded file, **Create a plugin**, and **Create with Claude**.

**Symptom: the plugin options are missing from the Add menu.**
The organization setting that lets members create skills also governs these options. Open **Organization settings > Plugins & skills > Policy** and look at **User-created skills**. While it is off, members can't upload or create skills, and the plugin options are hidden. If **Policy** is listed as its own page, the switch is called **Members can create plugins**. For the Claude Code command line, the counterpart is managed settings.

**Symptom: the policy is on, but one Enterprise member still can't create or add anything.**
On Enterprise, a member with custom roles also needs the **Create skills** capability in at least one of those roles. Go to **Organization settings > Roles**, open a role, and check its **Capabilities** tab. A role can't grant a capability that is off for the organization, so the policy has to be on as well.

**Symptom: the option is there, but the marketplace is refused.**
The organization's marketplace allowlist or blocklist doesn't permit that Git repository. The member sees one of two messages:

- **This marketplace isn't on your organization's approved list. Contact your administrator to get it approved.**
- **Your organization has blocked this marketplace. Contact your administrator.**

A manager who meets the same refusal through **Sync from GitHub** or **Sync from GitLab** in **Organization settings** gets a message naming the repository and the list that refused it.